**Q: If Claude knows which population to count, can't it just write its own WHERE clause? Seems harmless.**

Anthropic's warehouse skill skeleton treats that as a main risk. The skeleton, a placeholder version of the company's data warehouse skill from its June 3, 2026 article on self-service analytics, tells Claude to "always check segments" during the Discover step, when it searches the governed semantic layer for measures and dimensions by keyword. Segments are the named canonical population filters. The reason is written into the instruction itself: "hand-rolled WHERE clauses for these are the dominant wrong-answer mode". So before filtering a population in its own SQL, Claude is directed to look for an existing segment that already defines that population.